**I interrupted a session and tried to delete it right away, while it still showed `running`. It wouldn't go. Also, is delete even the right choice if we want to read later what the agent did?**

A running Claude Managed Agents (beta) session cannot be archived or deleted, including on Claude Models on Google Cloud (Anthropic managed). After `user.interrupt`, wait for it to go `idle`. A running tool call can complete first, and an open workflow run keeps the session `running`, so send a `user.message` asking the agent to stop any such runs.

For a later review, archive the session. Archiving keeps the history and blocks new events. Deleting is permanent and removes the record, the events and the sandbox, so delete only when you no longer need the history.